`anthropic.compaction` spans, which the Claude API emits through OpenTelemetry, have `anthropic.model_request` spans under them. During the OpenTelemetry beta, a query in an observability platform might have read a compaction's model or token usage from the `anthropic.compaction` span itself. As part of migrating from the beta, such a query should be pointed at the `anthropic.model_request` spans beneath that compaction span.